The team behind a code-migration tool noticed something odd in testing. Their Cancel button tells a Claude Managed Agents session to stop, the interface immediately shows "Stopped", and yet the agent is evidently still working for a while afterwards.

This is the expected behavior of `user.interrupt`, the event a client sends to interrupt a session. It does not halt the session instantly. The session keeps running until it reaches a safe boundary, and only then goes idle. With the TypeScript SDK, the request looks like this:

```ts
await client.beta.sessions.events.send(session.id, {
  events: [{ type: 'user.interrupt' }],
})
```

A more accurate interface shows "Stopping" once that call returns and keeps reading the event stream. It switches to "Stopped" on `session.status_terminated`, or on `session.status_idle` with a `stop_reason.type` other than `requires_action`.